Marco runs a bicycle repair shop, has Zoho Books connected, and is puzzled when Claude asks him to download a report anyway. The request comes from the month-end-prep skill in Anthropic's Small Business plugin. The Zoho Books connector has no P&L endpoint, so the profit and loss statement cannot be read through it. The skill tells Claude to ask for the **Profit and Loss** export before Step 2 of the close runs, even when the connector is connected. Marco finds it under Reports → Profit and Loss → Export, set to the target month. Claude is to give the reason in one line: *"Zoho Books doesn't expose reports through the connector, so I need the P&L export; everything else I can read directly."*